# Status signals and themes in the Claude for Manufacturing house style

Pages produced by the Claude for Manufacturing plugin follow `shared/artifact-style.md`, in which every color is a CSS custom property, or token. Components never carry a literal hex value, so one override point recolors the whole page.

Both a light and a dark theme are required on every page, and omitting dark mode is listed among the things not to do. Light values sit on a bare `:root`. The `prefers-color-scheme` media query is guarded by `:not([data-theme="light"])`, and `:root[data-theme="dark"]` repeats the values. With this arrangement an explicit toggle prevails whichever way it is set.

Status pills, the small uppercase stamps that mark a state, draw on these tokens. One appears in the proposal block, the panel for a fix that awaits the user's consent. That block is a `<div class="panel proposal">` holding this pill, then an `<h3>` with the name of the fix and a paragraph that explains it:

```html
<span class="status status--warn">Awaiting approval</span>
```

The style file's sample proposal is headed "Strip revision suffix". It suggests removing a revision suffix from part numbers and preserving the revision data in a separate column.

Pills also appear in the freshness banner, the table of data sources and refresh times, where a stale or missing source takes a `--critical` or `--warn` pill. The banner is mandatory on any page built from an export. A companion rule covers findings: a count is never rendered unless an example row comes with it.